Over 11,000 hours of labor a year is what one health system might spend if it has to abstract more than 22,000 surgical cases annually by hand. Abstracting a case means searching the electronic medical record for the details a clinical registry asks for. A trained abstractor averages an hour on each one, and a complex case can run to five or six hours. These figures describe the workload problem set out in Anthropic's customer case study on Carta Healthcare.